A cautious team lead wants to see every click and keystroke before it lands on the test desktop, and asks whether the example lets a person veto an action. The Computer Toolset Quickstart in Anthropic's anthropics/claude-quickstarts repository does, through the toolset's `confirm` option.

When he uses `run` (`run.py` or `run.ts`), the script that puts the model to work on a task, it shows him each call before it executes and runs it only if he answers `y`. Screenshots are the exception and go through without asking.

The companion script `exercise`, which sends calls to the desktop without any model involved, behaves differently: it passes a `confirm` that approves every call. He should expect prompts from `run` and none from `exercise`.